**When an SSH limit by role stops being enforced**

An organization that restricts SSH to certain roles may find that some desktop apps no longer enforce the restriction. Enforcement ended when the standalone Claude Science app closed, for members in a HIPAA organization and for members behind a proxy that alters or strips standard browser headers. In the meantime, an Owner can switch **SSH** off organization-wide in **Organization settings > Claude Science**. The lasting fix is an update: affected members install Claude desktop app version 20.35637.0 or later once it's available.